`slab-manifest/` and `safeguards-data/slab-manifest/` are folders in an Enterprise Frontier Safeguards (EFS) customer-held Amazon S3 bucket. Of the ingest, read, maintenance, media-erasure and verify roles that Anthropic's CloudFormation template creates, two have grants there. The read role can get objects and object versions and can list both. The maintenance role can read, write, soft-delete and list. The ingest, media-erasure and verify roles have no access to either folder.